When an AI output goes wrong, a skilled user can tell what type of error has occurred and respond in a way that suits it. That ability comes from keeping a compact, clear picture of the machine in mind, not from memorizing a catalog of all possible failures. This is the view of fluent AI use taught in Claude Academy's AI Capabilities and Limitations course.